Before a prior CAD model can be read and adapted, a person has to open it in the Fusion desktop app, because Fusion offers no route that works from the file alone. A script that opens the model from the hub might seem to skip that request, but it has not been verified on the connector and should not be depended on. For this reason the instruction in `adapt-prior-model.md`, part of the Claude for Manufacturing plugin, is that Claude asks the user to open the model.